`spiffe://prod.example.com/ns/inference/*`, used as the `subject_prefix` of an Anthropic Workload Identity Federation rule, matches every SPIFFE workload registered under the `inference` namespace. This is scoping by path segment. When a further namespace needs the Claude API, create another rule and another Anthropic service account for it, and leave the existing rule unwidened.

```json
"match": {
  "subject_prefix": "spiffe://prod.example.com/ns/inference/*",
  "audience": "https://api.anthropic.com"
}
```